A restore during a rollback of self-hosted Claude Managed Agents adds two follow-up tasks when the target release has workload authorization grants, the beta feature that gets each agent an OAuth access token. First, repeat each deletion that you made after the backup was taken. Second, if you had stopped an agent's access to an MCP server, carry out the steps for stopping that access again.